On VMs and bare metal, spiffe-helper runs as a system service that writes the Idira Secure Workload Access (SWA) JWT-SVID identity token for the Claude API. The service executes `spiffe-helper -config helper.conf` as the workload's user. Use a tmpfs directory for `cert_dir`, the token's output directory, to keep the token off disk. A reboot clears tmpfs, so the service must create `cert_dir` when it starts. In systemd, set:

```text
RuntimeDirectory=swa-agent/anthropic
RuntimeDirectoryMode=0700
```